**Can a Managed Agents session's spending limit be lowered mid-session, or does it only go up?**

Both directions work in Claude Managed Agents (beta). Update the session with a new `max_list_cost`, the field of the budget that holds the cap, and set it above or below the current value. The constraint is that the new cap must be strictly greater than the list cost the session has consumed so far, where list cost is the session's usage priced at public list rates. An equal value doesn't qualify. An update that breaks the rule gets a 400 error with this message:

```
budget.max_list_cost must be greater than the session's consumed list cost
```

For instance, a session capped at `"500"` (US cents, so $5) that has consumed exactly 200 cents can drop to `"300"` but not to `"200"`.